The warehouse-scheduling service at a flower wholesaler already reaches its models through Amazon Bedrock's Converse API. A colleague pastes `claude-opus-4-6` into the team chat as the name to use for Claude Opus 4.6, and the developer wiring it up wants to check before deploying.

That string is the wrong one for this route. On Amazon Bedrock, Claude Opus 4.6 is served on the `bedrock-runtime` endpoint, which covers the InvokeModel and Converse APIs, and it takes a Bedrock-style model ID:

```
global.anthropic.claude-opus-4-6-v1
```

The same ID applies whether the service calls InvokeModel or Converse. The colleague's shorter ID is correct on the Claude API, Microsoft Foundry, Claude Models on Google Cloud and Claude Platform on AWS. That last one is easy to confuse with Bedrock, but it is a separate platform and uses `claude-opus-4-6`.